For months, an analyst at an online bookshop has kept a laptop awake so that a timer script can start her reporting agent at nine each weekday. She would like the timing to belong to the agent's own configuration, and to see when it last ran and when it runs next.

A Claude Managed Agents deployment (beta), the configured instance of an agent, can carry a cron schedule in its optional `schedule` field. A returned deployment object shows it like this:

```json
{
  "schedule": {
    "expression": "0 9 * * 1-5",
    "timezone": "America/Los_Angeles",
    "type": "cron",
    "last_run_at": "2026-03-16T16:00:09Z",
    "upcoming_runs_at": ["2026-03-17T16:00:00Z", "2026-03-18T16:00:00Z"]
  }
}
```

The expression `0 9 * * 1-5` covers every weekday morning in the Los Angeles time zone. `last_run_at` reports the previous run, and `upcoming_runs_at` lists the timestamps of coming ones.